**Q: Surely the cloud platforms get a thinner version of Messages API support than the Claude API does? I was about to draw up a per-platform grid of supported models.**

That grid would have the same value in every row. Support for the Claude Messages API is stated once, in one entry shared by all seven platforms: "Available" for all models.

The seven are the Claude API, Amazon Bedrock, Amazon Bedrock (bedrock-runtime), Claude Platform on AWS, Claude Models on Google Cloud (Anthropic managed), Claude Models on Google Cloud (Google managed), and Microsoft Foundry. None of them has a different status or a shorter model list for this API. The shared entry concerns the Messages API's availability, so it says nothing about how other Claude Platform features are supported on each platform.